Rafael runs IT for an engineering firm on Claude Enterprise and wants to change the installation default of a company plugin collection once, from a terminal, without writing a program.

A single curl request to the Claude API's Update Plugin Marketplace endpoint does it:

```bash
curl https://api.anthropic.com/v1/organizations/plugin_marketplaces/$MARKETPLACE_ID \
    -H 'Content-Type: application/json' \
    -H 'anthropic-version: 2026-10-21' \
    -H "Authorization: Bearer $ANTHROPIC_API_KEY" \
    -d '{"default_installation_preference": "available"}'
```

He sets `MARKETPLACE_ID` to the ID of an organization-owned marketplace (prefixed `marketplace_`) and `ANTHROPIC_API_KEY` to an Admin API key with the `write:plugins` scope. The value `available` becomes the organization-wide setting of every Plugin there that has none of its own. Rafael should know beforehand that a default, once set, can be changed but not removed. The Plugins API is for Claude Enterprise only and excludes Claude Platform (Claude Console) organizations and those with HIPAA readiness enabled.